When Claude receives a `ui/message` request from an MCP App, the request started in the script of a view, a single rendered copy of the app's UI. The script passed an object with the role `"user"` and a `content` array of `text` blocks holding the message. The method that produces this request is `app.sendMessage`, from the MCP Apps SDK package `@modelcontextprotocol/ext-apps`. This TypeScript call assumes that `app` is an `App` that has already connected:

```ts
const { isError } = await app.sendMessage({
  role: "user",
  content: [{ type: "text", text: "Plan three dinners from milk, eggs, rice, and spinach." }]
});
```